A craft-furniture platform connects woodworkers with customers. Its roadmap lists a helper for people browsing tables and a second helper for the makers who sell them. The engineering lead has not yet decided how much of the system the team will operate, and he doesn't want to start from an empty repository.

Anthropic's commerce agent guide, one of the Claude Platform use-case guides, addresses both needs. It shows how to build shopping agents and merchant agents from an open-source blueprint, which matches the buyer side and the seller side of the roadmap.

The blueprint also runs on all three Claude build paths. These are the Messages API (the team writes the agent loop and runs its own tools and infrastructure), the Claude Agent SDK (loop and tool execution provided in a process the team operates), and Claude Managed Agents (Anthropic hosts loop, tool execution and runtime).